"What happens between my question and the reply?" asks a product manager at a furniture retailer, who must explain a prototype's steps to her team. The prototype follows the Claude Agent SDK research agent in the anthropics/claude-cookbooks repository, and the communication flow diagram in `claude_agent_sdk/research_agent/architecture_diagram.md` lays out the order.

The user begins by sending a query. A loop follows and repeats until the task is complete: the agent thinks, sends a search or read request to its tools, and receives their results. After the loop ends, the agent returns an answer to the user. The Mermaid diagram text reads:

```
User->>Agent: Query

loop Until Complete
    Agent->>Agent: Think
    Agent->>Tools: Search/Read
    Tools-->>Agent: Results
end

Agent-->>User: Answer
```

She can tell her team that one query may involve repeated rounds with the tools, because the loop is labeled "Until Complete" and shows no fixed count.